At a local history museum, a PHP cataloguing tool loads transcribed letters into the conversation without sending them, then asks for a description. One request is declined. The curator rewords the question, and the same letter goes out again with it.

This is how the SDK thread helper for message threads (beta, header `message-threads-2026-08-12`) treats staged messages. After a `stop_reason: "refusal"` response, it takes back only the messages given to that call. Messages added with `$thread->append(...)` (`thread.Append(...)` in C# and Go, `thread.append(...)` elsewhere), or given when the helper was created, stay staged. The next turn sends them in a new create request with the conversation from before the refused turn.

If the question led to the refusal, send a rephrased message. If the staged letter did, take the fields and conversation from `$thread->params()` and start a new thread without that message.